Marek's team hosts its code on GitLab, and he uses GitLab's command-line tool every day. He asks whether Claude Code recognizes GitLab tokens as secrets, and whether the tool's stored configuration is guarded like its GitHub counterpart's.

Claude Code 2.1.232 addressed both. It added secret redaction for these GitLab token families, identified by prefix:

```
glrt-  gloas-  glptt-  glagent-  glimt-  glsoat-  glcbt-  glft-  glffct-
```

Routable tokens beginning with `glpat-` or `gldt-` received full redaction in the same release. As for the command-line tool, the config store of the `glab` CLI was given the same sandbox and credential-path protection that `gh` has. For Marek, the place where `glab` keeps its configuration is treated the way Claude Code treats the `gh` equivalent.